`DISCORD_ACCESS_MODE=static` puts the Claude Code Discord plugin into static mode. Normally the plugin's server re-reads `~/.claude/channels/discord/access.json` on each inbound message; in static mode the access config is pinned to whatever was on disk at boot. One feature is lost as a result. Pairing, the flow in which an unknown sender receives a code that the owner approves, needs runtime writes and is therefore unavailable in static mode.